The operations team at a dental-clinic chain already runs its staff-scheduling assistant in a safeguarded workspace on Claude Platform on AWS. A developer now wants to route a new tool that drafts letters from patient charts through the same workspace, reasoning that stronger safeguards must suit sensitive records.

The charts must not go there. Enterprise Frontier Safeguards (EFS), a beta feature, is not a HIPAA-eligible service, and a Business Associate Agreement (BAA) does not cover it. Protected health information (PHI) should never be sent to a workspace that uses EFS. A second workspace is not the answer either: workloads with PHI belong in a separate organization that has HIPAA readiness turned on, which requires a BAA with Anthropic. The scheduling assistant can stay where it is as long as no PHI reaches it.